# Questions makers ask about Claude's Hardware Buddy protocol

**What is the Hardware Buddy BLE Protocol?**
It is the wire protocol used by the Claude desktop apps over Bluetooth LE (BLE). REFERENCE.md in the anthropics/claude-desktop-buddy GitHub repository documents it.

**Do I have to use the repository's code or a particular board?**
Neither is required. Hardware qualifies if it can advertise the Nordic UART Service, a serial-over-BLE standard, and parse newline-delimited JSON. Arduino, ESP32, nRF52 and a Raspberry Pi with a BLE dongle are examples.

**Where do I pair hardware in Claude for macOS or Windows?**
The BLE bridge starts out disabled. Selecting **Help → Troubleshooting → Enable Developer Mode** adds a **Developer** menu, and **Developer → Open Hardware Buddy…** opens the pairing window. From there, click **Connect** and choose the device in the scan list. Expect a Bluetooth permission prompt from the OS the first time.

**What name should the device advertise?**
One starting with `Claude`, so that the device picker can filter to it. Several devices stay distinguishable in the picker when each appends a few bytes of its Bluetooth MAC address.

**How does the desktop set the device's display name and owner?**
It sends commands, and the device acknowledges each one:

```
desktop:  {"cmd":"name","name":"Clawd"}
device:   {"ack":"name","ok":true}

desktop:  {"cmd":"owner","name":"Felix"}
device:   {"ack":"owner","ok":true}
```

The first sets the device display name and the second sets the owner name.

**What should the device do on `{"cmd":"unpair"}`?**
It should erase its stored BLE bonds and reply with `{"ack":"unpair","ok":true}`.

**How is `{"cmd":"status"}` different?**
That command carries no payload, and the device answers it with a status response containing a `data` object.